An operations analyst wants to move her team past asking an AI one question at a time and needs a prompt for a brainstorming session about work that could run unattended. Reid Robinson, Zapier's Lead Product Manager of AI, described Zapier's approach as asking, "What would you do if you could run Claude in your sleep?" Anthropic's Claude Enterprise case study says this mindset led Zapier to build sophisticated agent-based workflows in which Claude operates autonomously across multiple systems. Those workflows cover work from content generation to customer research. The case study frames this as a change in organizational capability, beyond gains in individual productivity.